**Claude status page and Claude Console login problems**

The Claude status page shows known service disruptions and maintenance activities. Visit it when the Claude Console login email has arrived but you can't log in with its link or verification code, and take note of the error message you see. If the page shows an ongoing system-wide incident, it's best to wait until service is restored before attempting any further troubleshooting.